An animal shelter's back office has a recovery script that pages through a session's history, finds each approval for a supply order and places the order. It treats any approval it sees as valid. The orders come from a Claude agent on Claude Managed Agents, through a custom tool that the shelter's code executes.

The script needs one more condition. In the output of `events.list()`, a tool confirmation (the `user.tool_confirmation` that answers a call evaluated as `ask`) counts only if it has a `processed_at`. One without that value should not be treated as a confirmation.

A successful send is not enough evidence either, because a confirmation for a call that an interrupt closed still returns 200. The script should also skip a call that already shows a result it didn't send, or whose thread has ended.